A data engineer named Sofia has her materials scattered: a template in one directory, migration notes on the desktop, a pipeline picture in downloads. She wants Claude to use all of them and leave its output somewhere predictable.

In Claude Cowork, she sets a working folder. She drags in the RFC (request for comments) template, the one-pager or notes she has already written, related past RFCs and the service's architecture diagram, then points Claude at that folder. A folder such as `RFCs / 0087-streaming-events` might hold:

```
rfc-template.md
notes-streaming-migration.md
current-pipeline-diagram.png
```

Claude reads from the folder and writes three things back to it: the draft, the alternatives table and the diagram.